Zero data retention, abbreviated ZDR, is not supported for Claude in Chrome, the browser extension that allows Claude to read, click, and navigate websites for users. Claude Cowork has the same limitation. An owner of a Team or Enterprise organization who is deciding whether to enable the extension should take into account that ZDR doesn't cover it.